**I tried Claude Haiku 4.5 for agent work and it failed too often. Has the newer Haiku closed that gap?**

On Anthropic's internal benchmark it scored much higher. The set has 79 scripted tasks in eight areas, including memory, multiagent and long-context work, run as Claude Managed Agents sessions with five attempts per task. Claude Haiku 5.5 at `medium` effort passed 91% to 93% of attempts in three runs on October 8 and 9, 2026; Claude Haiku 4.5 passed 63% in one run on October 8. Two cautions apply. An attempt passed only if the grader, Claude Sonnet 4.6, marked every checklist line as met, so the rates depend on that grader. The models were also compared as served, not at equal settings.